Connector calls in a third-party platform (3P) deployment of the Claude for M365 add-in, one that signs in with Microsoft Entra ID, leave the task pane on the user's machine and go straight to the remote MCP server. Each server's URL therefore belongs on the network allowlist, and each server has to allow CORS (cross-origin requests) for `https://pivot.claude.ai`. The authorization server of any MCP server with OAuth sign-in falls under the same rule. The servers concerned are the ones listed in `mcp_servers`.